**`Thread<T>`, `outputConfig` and `Schema` for structured output**

`client.Beta.Messages.Thread<T>(...)` creates a message thread helper in the C# SDK for Claude that yields parsed structured output. Message threads are in beta. Three other SDKs reach the same goal differently:

| SDK | Mechanism |
| --- | --- |
| Java | Create the helper with `thread(...)` and `outputConfig(MyClass.class)` |
| Go | `Send` unmarshals into the struct that `Params.OutputConfig.Format.Schema` points to |
| PHP | `send()` sets `parsed` on the text blocks when `outputConfig` names a model class |

Across all SDKs, the format given at creation is final for that helper's later turns.